A grant writer named Tobias has become good at telling Claude exactly what he wants: audience, length, tone. Yet he submits the first draft every time, assuming that a clear request guarantees a fitting result.

Tobias is practicing one half of a pair from the AI Fluency framework, which Claude Academy teaches in its AI Fluency Framework Foundations course. Description is the competency that helps you communicate your intentions clearly to an AI. Discernment is its flip side: it helps you evaluate whether what you receive meets your needs.

The two work hand-in-hand in a continuous feedback loop. Tobias describes the proposal he wants, evaluates the draft Claude returns, describes what should change based on that evaluation, and then evaluates the revision.